Writing a runbook for a public-library catalog assistant, a systems lead needs the exact opening steps for managing the organization from a terminal.

With the latest `ant` CLI and the admin role, the steps are these. They change environment variables, so they belong in a shell kept for administration:

```bash
ant profile list
unset ANTHROPIC_API_KEY
ant auth login --profile admin --admin
export ANTHROPIC_AUTH_TOKEN=$(ant auth print-credentials \
  --profile admin --access-token)
```

The listing marks the active profile with an asterisk; note it for switching back later. The next lines clear the API key variable, sign in under a separate profile with the `org:admin` scope, and export the token.

The runbook needs one warning. The sign-in makes `admin` the CLI's active profile, and other shells use it too. Until you switch back, clients in those shells that use the active profile, such as `ant`, can run as an admin.